**Our internal Git server uses a certificate from our own private CA. How do I get the self-hosted Agent Proxy to trust it?**

Add your private certificate authority's certificate to the trust store of the machine where the proxy runs, then restart the proxy. This works because the proxy checks the hosts that sessions call, along with the Anthropic API, against that machine's trusted certificates. When the proxy runs in a pod, the place to add the private CA is the image's trust store. Keep the restart short, because a runner can exit and interrupt its sessions if the proxy stays down longer than the runner's lease.